The `defer_loading` flag can sit inside `definition` when a tool is added by value in the Claude API's `inline-tools-2026-09-15` beta, which makes that newly added tool deferred. The `tool` value of the `tool_addition` block then looks like this:

```json
{
  "type": "tool_definition",
  "definition": {
    "name": "export_report",
    "description": "Export a report as CSV.",
    "input_schema": {"type": "object", "properties": {}},
    "defer_loading": true
  }
}
```

This form is meant for tools that emerge later in the conversation. A tool that the application already knows about at the first request belongs in `tools` with `defer_loading: true`, to be shown later by reference.